The "most permissive setting" rule decides plugin access when a Claude Enterprise member belongs to two or more groups with different installation preferences for the same organization plugin. From most to least permissive, the order is Required > Installed by default > Available to install > Not available. If Group A sets a plugin to "Not available" and Group B sets it to "Installed by default," someone in both groups gets it installed by default.